**Per-variant results: quality, cost and latency together**

A per-variant results report lists cost and latency beside quality for each variant in an eval, with absolute numbers first. That layout makes quality-versus-cost and quality-versus-latency trade-offs visible instead of implied. Pass rate by itself rarely answers what the user of a Claude eval wants to know: what quality is available at what cost and latency. Every performance number shown must reflect the model under test, not the rig surrounding it.